`workspaces` is the required argument of `anthropic_beta_telemetry_destination`, in the Anthropic Terraform provider, that sets which of the organization's workspaces an OpenTelemetry destination covers. It takes `all`, `include` or `exclude`. The `all` option covers every current and future workspace:

```terraform
workspaces = { all = {} }
```

The `exclude` option does the same but skips the workspaces that are listed. On Claude Platform on AWS, both options apply to every Region. A configuration can list at most 100 workspaces. To cover more, use `all`, or `exclude` with the workspaces to leave out.